**Attaching a terminal to a running Managed Agents session**

A session in Claude Managed Agents (beta) keeps running whether or not a terminal is attached to it. Anthropic's `ant` CLI offers a way to join one in progress:

```sh
ant beta:sessions connect sesn_011CZkZAtmR3yMPDzynEDxu7
```

On connecting, the CLI loads the existing transcript and then follows the session live. The view is also a control surface: the user can send a message, stop the agent mid-task, or allow or deny a tool call that awaits approval.

Two keys map directly to session events. Enter submits whatever is on the input line as a `user.message`, so a multi-line message needs Alt+Enter or Ctrl+J for its line breaks. Esc sends `user.interrupt`, which interrupts the running agent.

Leaving the view is a separate action from interrupting the agent. Ctrl+C detaches the terminal, and so does Ctrl+D when the input line is empty. The session carries on after a detach, and connecting again reloads its full history.

Other keys affect only the display. Ctrl+O switches detail on and off, where detail means tool inputs and results, token usage and status events. Passing `--verbose` or `-v` opens the view already expanded. PgUp and PgDn scroll; moving upward pauses live following until End is pressed.

One condition removes the controls over the session. When the session is `terminated` or has been archived, `connect` is read-only.